Starting a sync of a calendar service for Zoom Rooms takes a `PUT` request, the operation `syncACalendarService`. Finding out which calendar services exist is `getCalendarServices`, a `GET`, and removing a service is `deleteACalendarService`, a `DELETE`. The partner-built Zoom plugin's Rooms reference in anthropics/knowledge-work-plugins files these three calls, with `{serviceId}` identifying the service, under the tag Zoom Rooms Calendar.

```
PUT    https://api.zoom.us/v2/rooms/calendar/services/{serviceId}/sync
GET    https://api.zoom.us/v2/rooms/calendar/services
DELETE https://api.zoom.us/v2/rooms/calendar/services/{serviceId}
```